**Why editing a sandbox domain list prompts Claude Code users again**

An administrator who adds or removes a single allowed domain in server-managed settings can send users back to Claude Code's security approval dialog. This happens when users have approved `sandbox.network.tlsTerminate` or `sandbox.credentials`: each operates on the domain allowlist, so approving either one extends to the allowlist entries delivered in the same settings. By itself the list would not call for approval. The key that holds it is `sandbox.network.allowedDomains`.